Kofi manages workplace tools at a logistics company and wants to know whether automated meeting notes reach whole teams or just the one owner. So far he has relied on a survey that few people answer.

Each `meeting_notes_distributed` activity in the Claude API's compliance activity feed (`GET /v1/compliance/activities`) describes a distribution of the Claude Meetings assistant's notes, or one that could not happen. Three fields answer his question:

- `destination` says where the notes were sent: `email` or `unspecified`.
- `visibility` says who they were addressed to: `owner_only`, `recipients` or `unspecified`.
- `recipient_count` gives how many people the notes were sent to.

Comparing `owner_only` records with `recipients` records gives Kofi his split. When he averages audience size, he must allow for gaps, since `recipient_count` is optional and can be null. He should also read `outcome`, which says whether the notes were actually sent.